Suppose a developer on Claude Sonnet 4.6, where the Claude API keeps earlier turns' thinking blocks by default, wants those blocks out of the context window. A developer on Claude Haiku 4.5, where the API strips them by default, might want the opposite and prefer to retain them. One feature serves both, because it overrides the per-model default either way, and its name is thinking block clearing.